A birdwatching app stores years of sightings under each user's Claude account identifier and keeps people logged in for long stretches. Its developer must move to a service that can't verify ES256 and is drafting a script to relink accounts and force everyone to log in again. The algorithm switch doesn't call for either step. When a Sign in with Claude (beta) app is switched to RS256 in the Claude Console, the `sub` value in the ID token doesn't change, and refresh tokens aren't revoked. The switch does cover refreshes as well as sign-ins, so any code that verifies ID tokens from a refresh has to accept RS256 too. The change is reversible: an Admin sets **ID token signing algorithm** on the app's **Settings** tab to **ES256** to switch back.